Felix rolls out company policy to several hundred Claude Code installs and has been asking developers for screenshots to see what each session picked up.

Claude Code v2.1.274 or later logs this as the OpenTelemetry event `claude_code.managed_settings_resolved`, which records the managed settings a session resolved. It fires at three moments: once when the session starts, again if the managed settings or the policy helper's state changes mid-session, and when Claude Code refuses to start or ends the session for a reason named in the `error.type` attribute. The `managed_settings.trigger` attribute labels these `"startup"`, `"change"`, and `"refused"`.

One exception affects Felix's refusal counts. When a session is interactive and the folder hasn't been trusted, Claude Code doesn't export the refusal event, so those cases won't reach his telemetry backend.